**Brief for a bucket owner: what a shared EFS bucket will contain**

You administer the cloud account in which our Claude Platform workspace stores data for Enterprise Frontier Safeguards (EFS, in beta). This brief explains what's in your bucket today and what a proposed change adds.

**Today.** The bucket is selected under **Sealed Safety Data storage** on the workspace's **Enterprise Frontier Safeguards** card. That setting is mandatory and lists only storage we own. The objects it brings are prompts, responses, and model reasoning encrypted in Anthropic's format for automated safety monitoring. Nobody on our team can read them, including you as the bucket's owner.

**The proposal.** We'd like to pick the same bucket for **Safety Case and Transcript storage**. Claude Platform allows that choice at first save or afterward, under one condition per cloud. An Amazon S3 bucket must be able to receive Transcripts and Safety Cases. For Google Cloud Storage, the Data retention page must show the setting.

**What changes for readers.** Transcripts are prompts and responses written so that our team can read them, and they might include requests that never become a Safety Case. A bucket that held only unreadable data will then hold legible prompts and responses, so we need to plan who can read it.

**What Anthropic can do there.** Anthropic's identities can't read our Transcripts. Anthropic can read Safety Cases and the Safety Case Responses we write, using the review role if the bucket is on Amazon S3. Its identities can't write or modify those responses.